**`sub` in a workload authorization grant**

`sub` can change, so it doesn't identify an agent in a workload authorization grant, the JWT that a self-hosted Claude Managed Agents deployment signs and trades for an access token. Claims that agents share are unsuitable too. The authorization server relies on `iss` and `agent_id` together, which must name an agent that the deployment's operator listed for it. It then confirms that this agent can use the MCP server in `resource` and can have what `scope` requests, or the server's default if `scope` is absent.